One prompt version for a real-estate listing writer jumped far ahead of the others, and the developer suspects that test cases leaked into its examples. He wants teammates warned, yet he also wants the numbers visible until someone investigates. So far he has been posting caveats in chat, where they get separated from the results.

The hillclimb eval report can carry the caveat next to the data. In the hillclimb state schema (v2), each version under comparison is a variant, and a variant's `suspicious.note` surfaces as a WARNING badge. Hovering over the badge shows the note. He can set it to text such as "Prompt examples may overlap the test cases."

The flag does not exclude the variant from tables or charts. The listing-writer version stays beside the baseline with all its scores, so anyone reading the comparison has to weigh the warning themselves.